"Metabolist Dreams", "Brutalist Joy" and "Chromatic Silence" are example names for invented aesthetic movements, each within a limit of 1-2 words. Choosing such a name is where Claude starts when generating a visual philosophy for a piece of art, and a write-up of 4-6 paragraphs, described as "concise but complete", follows it. These instructions and examples come from canvas-design, a skill that Anthropic publishes in the anthropics/skills repository on GitHub.